**Question:** My Claude agent feels slow and I want to start tweaking things like effort, model and caching. Where do I begin?

**Answer:** Begin by writing down what "good enough" means, before you change anything. The Claude Cookbook guide "Latency Optimization on the Claude API" (published November 2, 2026) sets explicit accuracy and latency targets first, because the winning configuration has to be both accurate and fast, and several speed levers trade capability or cost for speed. Without an accuracy floor, you can't tell whether a faster setup quietly broke your agent.

The guide's example company picks its own numbers, such as at least 95% of tasks correct. Yours will differ, since the right targets depend on your product, your users, and how many errors you can tolerate.